**Q: Claude Code is acting strangely on my laptop. What should I check, and how do I report it if it turns out to be a real bug?**

Three built-in commands cover troubleshooting. Run `/status` first to confirm the basics: it shows your account, model, working directory and version, which can reveal that you are on a different account or in a different directory than you thought.

If those look right, run `/doctor`, which diagnoses install and environment issues.

When the problem seems to be in Claude Code itself, use `/feedback` (its alias is `/bug`) to report the issue to Anthropic. Be aware that the report goes with session context attached.